The Enterprise Admin Console, which hosts Claude Desktop 3P settings at Anthropic, treats single sign-on as recommended but optional. Single sign-on connects the organization's identity provider to its Claude organization. An organization that uses it should set it up before inviting users. If single sign-on is not configured, invited users sign in with their work email address.